The new Code tab reached third-party (3P) deployments in Claude Desktop v3.1623.0, dated 2026-10-20. It brought the New session page with saved environments (folders and SSH hosts), the session rail beside the conversation, sidebar grouping by environment, and the pickers under the message box. Four things remained unavailable in those deployments: Anthropic-hosted cloud environments, Remote Control, voice input, and worktrees for extra folders.